# Style guide entry: writing about Security posture in internal runbooks

Runbooks that cover Claude administration go wrong when they mix up names that look alike. Apply these rules whenever you describe Security posture, the claude.ai feature that rates an organization's settings against recommended security controls.

**Name the destination both ways on first mention.** In claude.ai Organization settings, readers click a sidebar item labeled **Security posture** and land on a page headed **Security Center**. These are one place. Write "open Security posture (the page title reads Security Center)" so that nobody hunts for a second screen.

**Refer to a control by its identifier.** A control is one recommended setting or practice, such as single sign-on. Each has a display name for people and an identifier, such as `sso_enabled`, that is the same for every organization. The identifier keeps a runbook valid across organizations.

**Do not promise that every control has values.** A control can have a current value (`current_value`) and a recommended value (`desired_state`). Write "can have", because an information-only control has no recommended value at all.

**Keep the two vocabularies apart.** An attestation is a person's recorded statement about a control, and a result is the rating that the control receives.

| Concept | Identifiers |
| --- | --- |
| Attestation value | `completed`, `accepted_risk`, `control_failed` |
| Result | `passed`, `failed`, `not_attested`, `descriptive` |

The word "Failed" appears on both sides, so always add the identifier. Someone who attests Failed records `control_failed`, and the control's result becomes `failed`. Controls that are not rated are the exception: they stay `descriptive` even when attested.

**Wrong:** "The attestation is `failed`."
**Right:** "The attestation is `control_failed`, so the result is `failed`."